**Getting files from the Claude desktop app onto a maker device**

A maker who wants to move GIFs, config blobs, firmware images or other files onto a paired Bluetooth LE device can do so from the Claude desktop app, as long as everything together is under 1.8MB. The user drops a folder on the drop target in the Hardware Buddy window, and its flat contents are streamed across. What the files contain doesn't matter to the transport. REFERENCE.md in anthropics/claude-desktop-buddy describes this mechanism as folder push, part of the Hardware Buddy BLE protocol.